The Texas Attorney General's news releases are available by RSS at `https://www2.texasattorneygeneral.gov/feeds/feeds.php?feed=pr`, as listed in the Regulatory Source Catalog for reg-feed-watcher, a skill in Anthropic's claude-for-legal regulatory-legal plugin. The Washington Attorney General, at `https://www.atg.wa.gov/news`, also offers RSS, split into separate feeds for news, AGO opinions and consumer alerts, and users subscribe to them from that page. The catalog's URLs were verified as of May 2026, and it warns that feed URLs change.